Devon manages vendor contracts at a furniture manufacturer. He is not an attorney, though he can call the company's outside counsel, and he wonders how to describe himself during setup. In Part 0 of the `cold-start-interview` skill in the `legal-builder-hub` plugin (anthropics/claude-for-legal), the question is who will use the plugin day to day, with three choices:

1. Lawyer or legal professional: an attorney, paralegal, or legal ops working under attorney oversight.
2. Non-lawyer with attorney access: a founder, business lead, contracts manager, HR or procurement person with an in-house or outside attorney to consult.
3. Non-lawyer without regular attorney access: someone handling it alone.

Devon fits option 2. For answers 2 and 3, the skill has Claude say once that installed skills will have their own guardrails based on role, and that the answer carries forward so it isn't asked per plugin.